A running result is a `tool_result` block whose `status` is `"running"`, and sending one as the first result of a custom tool call turns that call async on the Claude Messages API. Claude then keeps working, and your application delivers the outcome later in another `tool_result` block for the same call. Any other tool calls from the same response get their answers in that same message, as they normally would. The request also needs the wait tool (`wait_20261101`) in `tools` and a model from Claude Opus 4.8 on.